**Preventing Claude Code from publishing session output to claude.ai**

Claude Code's Artifact tool can publish the output of a session as a private web page on claude.ai. With no setting in place, whether the tool is offered depends on the account's availability. To remove it from all sessions covered by a given settings file, such as a project's `.claude/settings.json`, that file sets one Boolean to `false`. The key is `enableArtifact`:

```json
{ "enableArtifact": false }
```